An investor reviewing an AI content startup wants to know why it settled on one model provider so early and whether the choice was deliberate.

For Pressmaster, which produces thought leadership content for founders and executives, Anthropic's case study gives the history. The company began using Claude models in 2023, before API access was available, making it an early adopter. CEO and co-founder Raoul Plickat said, "Even in those very early stages, we noticed that Claude had something unique when it came to content quality and depth." He added that it gave the team a confidence in AI-generated content it had not experienced with other models at the time. Because Pressmaster's product depends entirely on output that reads as authentically human, that quality gap outweighed every other consideration.